Which parts of a request have to stay frozen? The author of a 3D-printing troubleshooting assistant on Sonnet 5.5 asks this after freezing the chat messages and still losing the model's earlier reasoning whenever a printer-specific tool is added.

Preserved thinking, the check that Sonnet 5.5+ applies to replayed `thinking` blocks, covers three parts:

1. the top-level `system` prompt
2. the set of `tools`
3. every message before the `thinking` block

The block's `signature` records all three. When the transcript comes back, the Claude API recomputes the record from what the client sent and requires a match. Frozen messages satisfy only the third part, and a tool added mid-conversation changes the second. The assistant has to keep the prompt and the tool set unchanged as well. Reordering the `tools` array is not an edit.